The `name` field is a required entry in the YAML frontmatter of `SKILL.md`, the file that holds an Agent Skill's instructions for Claude. Four validation rules apply to it. The value has a maximum length of 64 characters. Only lowercase letters, numbers and hyphens are allowed. XML tags are not permitted, and neither are reserved words. Under the character rule, a value with an uppercase letter, a space or an underscore is not valid.